**How to investigate a fallback credit retry that fails to redeem**

With fallback credit (beta, header `fallback-credit-2026-07-01`), a refusal from the Claude API can include a token that you send on a retry to another model, so that you don't pay to cache the conversation twice. When the token isn't accepted, work through these steps.

1. **Rule out a damaged token.** The 400 error `fallback_credit_token: invalid or malformed` tells you that the token was altered or truncated between the refusal and the retry. Pass it along exactly as you received it. If you no longer have the intact value, retry without a token.

2. **Put the two requests side by side.** For a retry that the API says doesn't match, log the body of the refused request and the body of the retry, together with the `anthropic-beta` header of each. You can ignore differences in key order and whitespace, since neither affects the match. Include the headers because a beta sent on just one request can fail the match with the same message as a body difference.

3. **Have the API name the cause.** In a test, send the token with `mode: "best_effort"` and read `reason` in the response. Budget for this step, because the test request is billed.

4. **Escalate with both identifiers.** If the cause is still unclear, contact support and supply two request IDs: the one for the refusal and the one for the retry.